Twenty years from the earliest non-provisional filing is the rule the IP Counsel plugin's register template gives for when a US patent expires, and the date is stored as `expiration_date`. USPTO fees are driven by a separate field, `entity_size`, whose value is large, small or micro. Both appear in the US patent entry of `portfolio.yaml`, the register maintained by the `/ip-legal:portfolio` skill in Anthropic's claude-for-legal GitHub repository.